Two people share the AWS setup for a museum audio-guide app built on Claude Platform on AWS. The lead engineer has to be able to do anything, while a colleague who compiles weekly reports only looks things up, using an API key.

A managed IAM policy exists for each of them. `AnthropicFullAccess` grants `aws-external-anthropic:*`, meaning every action under the platform's IAM service prefix, and it suits the lead. `AnthropicReadOnlyAccess` grants `Get*`, `List*` and `CallWithBearerToken`, the action that permits authenticating with an API key, and it suits the colleague. Action names follow the AWS `VerbNoun` convention, so the two wildcards form a clean read-only boundary.

Both policies apply to `Resource: "*"`. Read-only is still broad: the wildcards reach content in every workspace, including file contents and batch results.